**In-chat preview in the ip-legal cease-desist skill**

The cease-desist skill in Anthropic's ip-legal plugin (claude-for-legal repository) tells Claude to show a cease-and-desist draft in chat as plain text and iterate on it before writing the .docx to disk. A reviewer-facing closing note is appended to that preview only and is stripped from the .docx. The note says the draft is for attorney review and is not a letter ready to send, and it states: "A licensed attorney reviews, edits, and takes professional responsibility before sending."